**Q:** Somebody from sales added Claude to #random without asking anyone. I assumed only admins could invite it. Is our Slack misconfigured?

**A:** No, this is expected: with Claude Tag, any member can invite Claude to a public Slack channel. To limit Claude to channels you approve, control the on/off setting in two parts. Turn Claude on explicitly in each approved channel, and turn it off by default so that other channels inherit "off."

You can turn on approved channels through the Claude Tag API, which is in beta and available to Claude Enterprise organizations only. An organization owner changes the default in claude.ai. Handle the approved channels first, because switching the default off also turns Claude off in channels that are in use.